**Q: Setting access one plugin at a time is getting tedious. Our Claude Enterprise marketplace holds dozens. Is there a marketplace-level option, and where do I get the ID?**

There is. In the Plugins API, `POST /v1/organizations/plugin_marketplaces/{marketplace_id}` sets the default installation setting for that marketplace's plugins. An installation setting is what determines who can use an organization-owned plugin.

To find the ID, call `GET /v1/organizations/plugin_marketplaces`. Marketplace IDs look like `marketplace_01Lp8uM5qS1yG6tV3aW4kQ7r`. Once you have one, `GET /v1/organizations/plugin_marketplaces/{marketplace_id}` looks up that single marketplace, which lets you confirm you've picked the right one before changing it. Your Enterprise Admin API key can use `read:plugins` for the two lookups and `write:plugins` for the update.